**How to list every organization member with the Go SDK**

The Claude Admin API lets a program manage an Anthropic organization, and the Go SDK exposes it under `client.Beta.Organization` in releases from August 26, 2026 on. These steps read the whole member list, which the API delivers in pages.

1. Build the parameters. Go parameter types for the Admin API are named on the pattern `anthropic.BetaOrganizationUserListParams`. Wrap the `Limit` value as `anthropic.Int(10)`.
2. Call `ListAutoPaging` on `Users`. It returns an auto-pager, an object that fetches more pages as you advance.
3. Advance with `Next()` and read each member with `Current()`.
4. After the loop ends, check `Err()` and handle any error it reports.

```go
users := client.Beta.Organization.Users.ListAutoPaging(ctx, anthropic.BetaOrganizationUserListParams{Limit: anthropic.Int(10)})
for users.Next() {
	user := users.Current() // ...
}
if err := users.Err(); err != nil { /* handle */ }
```

If the program also needs details about the organization itself, call `client.Beta.Organization.Get(ctx)`. Watch the method name when porting a script from Python, where the same operation is written `client.beta.organization.retrieve()`.

Plan for paging on the rate-limit reports as well. Both the organization list and the per-workspace list (`rate_limits` and `workspaces.rate_limits` in Python spelling) are paginated, so a Go program should page through them as it does other list endpoints and never count on one response being complete.